A developer who wants Claude to attribute answers to their own documents doesn't have to pick a particular model to get that behavior. All Claude models accept the content block designed for the job, whether the request goes to `claude-haiku-4-5-20251001`, `claude-sonnet-5` or `claude-opus-5-6`. That block type is `search_result`, and the Claude Platform feature is called search results. Citations that draw on such a block carry the source and title that the developer supplied.